Saving a history of prompts and evaluating prompts were both outside what Anthropic's Claude Console tool for trying models and API features could do at the time of its rename. That tool is Playground, previously Workbench. Anthropic noted the two gaps in the changelog entry "Workbench is now Playground," using the word "currently," which ties the statement to the time of that entry.